**How to start a Claude Team plan for a small team**

The Team plan is a business plan for Claude, Anthropic's product, and it is bought by the seat. Anthropic gives two routes for starting one on claude.ai, and both depend on your work email.

*Step 1: Confirm that the two-seat minimum applies to you.* New Team plans have a minimum of two seats when you buy the plan on claude.ai, in the locations where the Team plan is available. Check that the Team plan is offered in your location before you continue.

*Step 2: Choose the route that fits your account.*

- If you have a Free, Pro, or Max account on your work email, go to claude.ai/upgrade from that account.
- Otherwise, sign up at claude.ai/login with your work email and choose the Team plan.

*Step 3: Order at least two seats.* Two is the smallest number that a new Team plan accepts.

If you remember a higher requirement, the rule has changed. The minimum used to be five seats, and Anthropic reduced it to two in a change announced on July 16, 2026. The company's reason was that a small team should be able to sign up for a business plan without paying for five seats.